A property management startup keeps its maintenance tools on an MCP server. A Go developer lists that server in her request to the Claude API, leaves `Tools` empty and assumes the setup is finished. A reviewer points out that half of it is missing.

The MCP Connector, a beta feature, needs two matching pieces on `client.Beta.Messages.New`. One is a server entry in `MCPServers`. The other is a `BetaMCPToolsetParam` in `Tools`, whose `MCPServerName` names the same server.

```go
Betas: []anthropic.AnthropicBeta{anthropic.AnthropicBetaMCPClient2025_11_20},
MCPServers: []anthropic.BetaRequestMCPServerURLDefinitionParam{
    {URL: "https://mcp.example.com/mcp", Name: "maintenance"},
},
Tools: []anthropic.BetaToolUnionParam{
    {OfMCPToolset: &anthropic.BetaMCPToolsetParam{MCPServerName: "maintenance"}},
},
```

Here `Name` and `MCPServerName` both read `maintenance`. If she renames the server later, she changes both strings. These fields belong to `anthropic.BetaMessageNewParams` in the Anthropic Go SDK.